Yuki, an event planner, opens the approval choices for her Google Drive tools in Claude. One tool offers only two options, another is grayed out, and a coworker's menu shows more.

Her employer is on the Claude Enterprise plan, and her role is set to "Custom." Her custom role grants and the organization-wide tool policy together produce an effective ceiling for each tool, and that ceiling limits her personal per-tool approval menu. The full menu holds "Always allow," "Needs approval," and "Blocked," plus "Always ask" if that option is available. A ceiling of "Always ask" removes both "Always allow" and "Always ask," leaving "Needs approval" and "Blocked." A ceiling of "Blocked" grays the tool out.

Yuki can't raise the ceiling from her own settings. The change has to be made on the role's Connectors tab or under Organization settings > Connectors, whichever is stricter.